Ben has a bug fix and a new feature due this week, and after each change he repeats the same check that the app still runs. He has heard of two ways to split work across Claude Code and can't tell which fits which need.

Anthropic's AI-native SDLC playbook distinguishes them. A parallel session is a second full Claude Code instance handling its own task in its own git worktree, a separate checkout on its own branch. It knows nothing of other sessions; only the engineer steering them connects them. A subagent lives inside one session as a scoped helper with a separate context window and tool limits, and suits jobs that recur across tasks, such as verifying the app behaves as expected.

So parallel sessions let Ben keep more tasks in flight, while a subagent keeps each session focused on its own task.